Where a page is located, what it is called and when its site was last updated are all reported for pages found by the web search tool on the Claude Messages API. Those three facts are in `url`, `title` and `page_age`, the last with a value such as "April 30, 2025". A fourth field, `encrypted_content`, must be sent back whenever the conversation continues; leaving it out or modifying it gives a 400 validation error. Together with `type`, these fields make up a `web_search_result`, listed in the `content` of a `web_search_tool_result` block.